Anyone checking which desktop release carried Claude Code 2.1.359 can look to the release dated 2027-01-05. On that date, Claude Code 2.1.359 shipped as the bundled version inside Claude Desktop v20.24353.0, so a computer that updated to that desktop release got 2.1.359 as its built-in Claude Code.